**I have to write a one-paragraph recommendation for my manager on how we access Claude. What criteria actually decide it?**

Match your team against two short lists.

The first-party Claude API is the best fit if you are building a new integration, need full feature access, or want a direct relationship with Anthropic.

A cloud platform API, on AWS, Google Cloud or Microsoft Azure, is the best fit if you have existing cloud commitments, specific compliance requirements, or a need for consolidated cloud billing.

A team with committed AWS spend, for example, points toward a cloud platform, while a fresh project with no such ties points toward the first-party API. If you recommend a cloud platform, add that feature availability varies by platform and should be checked on its page.